**Q: How does the commerce-builder eval command learn what my agent does before writing cases? And what if I haven't documented it?**

`/author-commerce-evals` (commerce-builder plugin, anthropics/commerce-agents) first has Claude read `## Commerce agent decision record` in the project's `CLAUDE.md`. The role sets the datasets, one per agent when both shopping and merchant roles exist. The v1 index limits cases to indexed flows, plus a refusal case for an unindexed write flow. The renderer modes are read too; `ui` events exist on every surface, so component assertions stand. Cases for stubbed methods carry a skip reason, and rows for absent systems are replaced. Without the record, Claude first gets the role, the flow set and a source of real ids. A fixture-backed backend counts as a catalog.